Time and cost are worth checking after the first whole-repository security scan, because even a small repository can take hours, run up far more cost than a pull request review, and end with no report if the job's time limit is exceeded. Lowering `scan_effort` or switching `model` reduces both. Opus is the choice in the sample workflow because the default, Fable, is several times as expensive here. These points are made by the CI guide of the Claude Security plugin for Claude Code about its scheduled scan in GitHub Actions.